Replaying a saved Claude Mythos 5.2 conversation through a different, unlinked account loses part of it, because the API discards the reasoning blocks that some other account generated. Use the originating account, or one linked to it, for each replay. Those blocks are the `thinking` content blocks in Messages API responses. In ordinary multi-turn use of `claude-mythos-5-2` they go back with every turn exactly as received, and a block that looks empty should be returned too instead of being filtered out.